Decrypt, run the hook, check with Anthropic, forward: that is the order a request follows when a session in a Claude Code self-hosted environment sends it through the self-hosted Agent Proxy, which is in public beta. Decryption relies on the proxy's interception certificate authority (CA), trusted by sessions. An installed request hook gets the first chance to block or answer. Anthropic then receives a check describing the request and tells the proxy what to do. If allowed, the request leaves from your network carrying the host's credential, where one is set up. Some steps are skipped for Anthropic API connections and for GitHub traffic using Anthropic-managed git.